**I cover a handful of stocks and earnings season buries me. Is there a Claude add-on aimed at research analysts?**

Yes, Anthropic's open-source financial services plugins for Claude include an equity research plugin. It handles four kinds of work: writing earnings updates, writing initiating coverage reports, tracking catalysts, and screening for new ideas. That spans both the names you already cover and the search for the next one.

Equity research is an add-on, so it sits on top of the core financial analysis plugin. Add financial analysis from the Financial Services marketplace first, since it carries the shared tools and the data connectors for financial data providers, and then add equity research. The reports are AI-generated financial analysis, so a qualified professional should always review them before they feed a decision.